Auto is the approval mode in which Claude Cowork scheduled tasks start when Claude creates them for a person, provided the organization allows it. The October 1 changelog reported that runs of these tasks used tools without asking first. To change a task to Manual mode, the person edits the task. In the legacy interface, recognizable by **Chat** and **Cowork** in the message box, Auto is labeled **Automatically approve** and Manual is labeled **Manually approve**.